Retry logic for the meeting join is one of the key takeaways in the Zoom plugin's Linux transcription bot guide, and the reason given is that the owner has to be present. That presence requirement comes from the credential the guide recommends when a transcription bot built on the Zoom Meeting SDK for Linux joins an external Zoom meeting, the OBF token.